Teams shipping a Zoom SDK on several native platforms under shared auth and version controls have two guides to draw on. Android, iOS, macOS, and Unreal are grouped in "Native Meeting SDK Multi-Platform Delivery"; Android, iOS, macOS, and Unity are grouped in "Native Video SDK Multi-Platform Delivery". Building Video SDK sessions in Flutter mobile apps and building custom video sessions in React Native each have their own guide. All are listed by the `zoom-general` skill in the Zoom plugin of the anthropics/knowledge-work-plugins repository.